**Simplest cron-style check for new cases and notices**

*We're a small team and don't want event plumbing. Can a recurring job tell us when Enterprise Frontier Safeguards drops a new file?*

It can, and it needs no change to the Case bucket. On Amazon S3, have the job call `ListObjectsV2` on `review-cases/` (Safety Case files) and `review-notices/` (Safety Notice files). Compare each result with the list from the previous run, and alert on every object that is new.

On Google Cloud Storage, both prefixes sit inside a folder named after your Anthropic organization ID. Call the JSON API's `Objects: list` method on `<organization ID>/review-cases/` and `<organization ID>/review-notices/` on a schedule, and alert on each new object. The feature is in beta.